Because adaptive thinking leaves the length of reasoning up to Claude, the amount spent on a request is something a developer reads afterward from the response. The Claude Messages API reports it two levels below `usage`. The sample here shows 505 output tokens and 163 tokens of thinking, and the second figure comes from the `thinking_tokens` field under `output_tokens_details`.

```json
{"usage": {"output_tokens": 505, "output_tokens_details": {"thinking_tokens": 163}}}
```